**Scoring a help-desk bot without reading every reply**

Priya maintains a help-desk bot that answers from company documents, and she checks its replies by hand each Friday. The Claude Cookbook guide "Retrieval augmented generation" (published July 2, 2024) shows a way to automate that check. Its end-to-end evaluation hands a second model, the LLM judge, two texts for each question: the Generated Answer from the pipeline and a Correct Answer written as the reference. The judge replies in XML:

```xml
<content>
<explanation>The Generated Answer is correct. ...</explanation>
<is_correct>true</is_correct>
</content>
```

Priya can tally the `true` and `false` values in `<is_correct>` for an accuracy score and read `<explanation>` to see why an answer failed. The recorded run used Claude 3 Haiku for generation and Claude 3.5 Sonnet as judge, so absolute numbers will differ on current models.